Grace notices that her prompts to Claude Code are terse. She knows the background of each task well, but typing it all out feels slow, so she sends one-liners that leave out the edge cases she could easily explain aloud to a colleague.

Voice input in Claude Code addresses exactly that. Most of the Claude Code team's coding is done by speaking. The reasoning is that you speak roughly 3× faster than you type, and your prompts get more detailed as a result.

To try it in the CLI, Grace runs `/voice`, holds the space bar and talks through the task, including the details she used to skip. On Desktop she would press the voice button with the microphone icon. Voice is off by default in Claude Code, and her organization's policy may disable it.